Either side, user or developer, can end the link that remains after certain logins with a Claude account. The logins that produce this link are the ones where the app asked for offline access, which allows it to obtain new ID tokens later on. In signing in with Claude, a beta feature of Claude Platform, the link is named a sign-in connection.